Choosing where to put material in an Agent Skill on Claude Platform starts from what the material must do. When a step has to be reliable and deterministic, it belongs in code, meaning a bundled script. When Claude needs to look up a fact, for instance a detail in a database schema, the fit is a resource. When the aim is flexible guidance on how to approach the work, Markdown instructions are the right type.